A person who wants the logic gaps in a client pitch found, or who has several hypotheses for why a recent video went viral, can raise the question with Claude out loud. The same goes for getting feedback on communication style while rehearsing an important conversation, and for checking product roadmap ideas against competitive research after brainstorming them. Anthropic listed these four as things to try in Claude's voice mode when it announced an update on July 23, 2026.